**EFS eligible** is the Claude Console control that marks an existing user profile as eligible for Enterprise Frontier Safeguards (EFS). An Organization Admin opens the profile and turns it on. For a new profile, the admin follows **Add user profile** on the User profiles page at `https://platform.claude.com/user-profiles`. The **Eligibility list version** control preselects the newest version of Anthropic's eligibility list, so an admin who matched the customer against an older version has to select that one.